**Q: Which status means "finished successfully" for a Claude Managed Agents session? I can't spot one in the list.**

No status says that on its own. In Claude Managed Agents (beta), a session that completes its work goes back to `idle`. It doesn't move to `terminated`, which is reserved for sessions that ended through an unrecoverable error or were archived.

The catch is that `idle` only means the agent is waiting for input, and that covers unfinished situations too. The agent might be waiting for a user message or a tool confirmation, and a workflow run can still be open while the session is `idle`. Before reporting success, rule out a pending confirmation and an open run.